Joint events with Anthropic in Brazil and an exploration of fine-tuning, meant to pair Anthropic's models with proprietary solutions, were among the plans of one Claude customer in advertising technology (adtech). Its broader aim was to transform the adtech industry by building a deep tech company through AI. João Sobreira, co-founder of Advolve, stated these intentions in Anthropic's customer story about his company.